Five developers at a tutoring startup share one project area, and each picks a geography setting for model requests in their own code. Their lead, Amara, keeps a wiki note asking everyone to use the US option so that configurations match, but people forget it.

Amara can put the rule in the Workspace itself. The Claude API's Create Workspace endpoint (`POST /v1/organizations/workspaces`) takes a `data_residency` object whose `allowed_inference_geos` field sets the permitted inference geo values. It accepts either the string `"unrestricted"`, which is the default and allows all geos, or an array of specific geos drawn from `"global"` and `"us"`.

```json
{
  "name": "Tutoring App",
  "data_residency": {
    "allowed_inference_geos": ["us"],
    "default_inference_geo": "us"
  }
}
```

Because she supplies a list, `default_inference_geo` must be a member of it, so she sets it to `"us"` instead of leaving the `"global"` default.